**An agent's list of allowed roles on Amazon Bedrock**

A list of allowed roles can be attached to a Claude Managed Agents agent on Amazon Bedrock (beta), and no response shows it. When it exists, the IAM role a session runs as must appear in it. That holds for a role named in `execution_identity` and also when the session takes the agent's own role. If the role is missing from the list, `POST /anthropic/v1/sessions` fails with a 400 error. Use a new agent then, since a new agent has no list.